A studio that makes escape-room puzzle apps wants its freelance programmer to work in Claude Code, but does not want him creating or deleting the team's API keys. Its story writer only needs somewhere to try prompts.

Organization-level roles in a Claude Console organization separate these needs. All five include the playground, and each of the others adds something to `user`:

| Role | Beyond the playground |
| --- | --- |
| `user` | Nothing further |
| `claude_code_user` | Claude Code |
| `developer` | Managing API keys |
| `billing` | Managing billing details |
| `admin` | All of the above, plus managing users |

The freelancer fits `claude_code_user`, which grants Claude Code with no key management. The writer fits `user`. The studio head, who adds and removes people, needs `admin`, the only role that manages users. These roles belong to Claude Console organizations; Claude Enterprise organizations use a different set.